**Q: After a model upgrade our accuracy held steady, so the old prompts must be fine as they are, right?**

Steady accuracy doesn't show that. Prompts written for an older Claude model make a newer one over-work, and the symptom is cost. In Anthropic's support-desk evaluation, prompts carried over without an audit cost noticeably more per ticket on the newer model, with no change in accuracy. The audited versions were cheaper and, in one migration, more accurate as well.

Compare cost per completed task before and after your upgrade, then audit the prompt text. The `prompt-audit` subcommand of the `/claude-api` skill does that job. Current per-model figures are on Anthropic's Cost Optimization page, and they change with each model release.